Some brands' Facebook pages can't be found or resolved even after the available strategies have been tried, and such a brand cannot go into QuickDesign's Spy Brands ad library during that turn. The expected response is for Claude to stop, say this plainly to the user, and propose that the user fetch the Facebook URL by hand. This limit on retrying the lookup behind `spy add` is one of the QuickDesign skill's rules.